`org_claude_code_managed_settings_mode_updated` is the Claude Compliance API activity type for a change of serving mode in Claude Code managed settings. There are two serving modes: one settings document that covers the whole organization, or profiles assigned by user group. The activity is recorded when the organization switches between them, and it can be selected with the `activity_types[]` parameter of `GET /v1/compliance/activities`.